A cease-and-desist draft may not apply as written when the infringing conduct, the counterparty or the forum lies outside the jurisdictions the drafter assumed. Claude is therefore instructed to raise such a mismatch before it starts drafting. The baseline for comparison is whatever jurisdiction the matter declares or the practice profile lists under `Registered in:`. This jurisdiction assumption is part of the `cease-desist` skill in Anthropic's IP Counsel plugin, `ip-legal`, in the `anthropics/claude-for-legal` repository.